**Q: I poll Claude Managed Agents events in Python over raw HTTP with `httpx.Timeout(n)`, so a request can't outlast n seconds. Yet my worker hung far longer. Bug in httpx?**

No, the timeout doesn't mean what you assumed. `httpx.Timeout(n)` and the `requests` form `timeout=(c, r)` act as per-chunk read timeouts. They reset on every byte received, so a connection that keeps trickling data can block indefinitely.

A hard wall-clock deadline on raw-HTTP polling has to be enforced by your own code. Track `time.monotonic()` at the loop level, compare it with your deadline, and exit explicitly once it passes.

The preferred route is to drop the hand-rolled HTTP and use the SDK's `sessions.events.stream()` for live events and `sessions.events.list()` to fetch them.